# Decision guide: getting content out of Cowork sessions

Cowork monitoring, available on Team and Enterprise plans, exports OpenTelemetry events to an organization's collector. Events carry metadata, and they can also carry content such as user prompt text, model response text, and tool inputs. The right control depends on the goal.

**One choice for the whole organization.** Use the **Content capture** checkboxes in **Organization settings > Data and privacy**. They are set once. Not every organization has them yet, and one whose settings don't show them sets content capture on each device.

**A choice delivered to each device.** Deploy `otlpContentCapture`, a managed configuration key that is also called a device policy, to each user's device. Cowork sessions running on that device follow the key. Cowork sessions that run in the cloud and start from Claude Desktop on that device can follow it as well.

**Content from chats in the unified Claude experience.** Select the checkboxes. A chat follows them and does not follow the device key, so deploying `otlpContentCapture` does not change what a chat sends.

**Neither setting.** Events then hold metadata only on current versions of Claude Desktop, on the web, and in the mobile app. Some older versions of Claude Desktop are an exception and send content, so leaving both settings unset does not keep content out on every version.

**Session transcripts on request.** This need is served by a different tool. The Compliance API retrieves transcripts of Cowork sessions when asked, and it requires an Enterprise plan. A Team organization can use monitoring but cannot retrieve transcripts that way.